Creating an `anthropic_beta_external_storage` resource with the Anthropic Terraform provider does two things: it creates the storage and it activates it. Activation is the point at which Anthropic checks the bucket, so the bucket and Anthropic's access to it must already be set up. If a check fails, the apply fails and shows the failed checks. The next apply then replaces the storage.